Four typical jobs suit the text editor tool, the Claude API feature for viewing and modifying text files. In code debugging, a supported model such as claude-opus-5-6 identifies and fixes bugs, from syntax errors to logic issues. In refactoring, it makes targeted edits that improve structure, readability and performance. For documentation generation, it adds docstrings, comments or README files to a code base. For test creation, it analyzes the implementation and writes unit tests based on that analysis.